**How do I set the permission policy for a Managed Agent's tools? Is it just the string "auto"?**

It's an object with a `type` field, so write `{ "type": "auto" }`. In Claude Managed Agents (beta `managed-agents-2026-04-01`), place it under `permission_policy` inside `default_config`, the defaults object of the built-in toolset entry, in the JSON body of `POST /v1/agents`:

```json
{
  "type": "agent_toolset_20260401",
  "default_config": { "permission_policy": { "type": "auto" } }
}
```

The name `auto` doesn't mean that calls always run unattended. Under this policy a tool call can pause and wait for your approval, so plan for answering it. When nobody is watching the run, answer `deny`, and never answer `allow` to every paused call.